**My understanding is that our org admins can edit or remove the custom RBAC roles but can't touch the built-in ones. Have I got that right?**

Yes, that matches the documentation for the `anthropic_rbac_roles` data source in the Anthropic Terraform provider. It distinguishes two kinds of RBAC Role under each item's `source` attribute. A `built_in` role is provisioned by Anthropic, and the organization's administrators cannot change or delete it. A `custom` role is one that the organization's administrators can both change and delete. The data source itself only reports which kind a role is, since `source` and its nested attributes are read-only. The documentation also cautions that more values of `type` may be added, so these two kinds may not remain the only ones.